**One of our users says a prompt that Inference hooks blocked is still sitting in their claude.ai chat. Is that a bug?**

That's expected behavior. A denial from your AI security server keeps the request from reaching the model, but it doesn't remove the message from the Claude product. The product stores prompts and responses under its own data retention rules whether or not hooks are on, and on claude.ai a blocked message stays in the conversation.

The Inference hooks system, available to Claude Enterprise organizations, is separate from that storage. It holds no copy of prompt or response content. What it does store is your hook configuration plus metadata about hook activity, such as verdicts, timestamps and request identifiers.